Anthropic's 2026 Agentic Coding Trends Report compares cycle times for two versions of the software development lifecycle (SDLC). It puts the traditional SDLC at weeks to months per cycle and the agentic SDLC, in which AI agents do the implementation, at hours to days per cycle. According to the report, the traditional stages remain in place. What changes is speed: agent-driven implementation, automated testing and inline documentation collapse cycle time from weeks to hours, and monitoring feeds directly back into rapid iteration.